A senior backend engineer prefers to type every setup step herself, so she can see what each one changes. She wants to wire an AI agent into her team's issue tracker without a guided walkthrough.

The Linear × Claude Managed Agents quickstart (`managed-agents/linear` in anthropics/claude-quickstarts) has a manual path of four commands:

```bash
ant auth login                  # or export ANTHROPIC_API_KEY
ant apply agents environments
cp .env.example .env
bun run dev
```

The first authenticates with Anthropic, and `export ANTHROPIC_API_KEY` is the alternative. The second uses the `ant` CLI to create the agent and its environment and record their IDs in `claude-lock.json`. After copying `.env.example` to `.env`, she follows the local dev checklist in `skill.md` for the Linear and webhook halves. Only then does she start the bridge with `bun run dev`.